**Q: Where do deals and regulation fit into a deck made with the competitive-analysis skill in anthropics/financial-services? I'd like recent acquisitions covered.**

They belong to Step 8, which the skill calls strategic context. It comes after the comparative analysis and just before the synthesis, and it has four subjects: M&A transactions, partnership trends, capital raising patterns and regulatory developments.

For acquisitions, the skill asks for both the multiples and the rationale of each transaction. The format of the M&A transaction table is given in a separate file, `references/schemas.md`, which the skill directs Claude to consult for that table.